# Troubleshooting: changing the billing address for Claude API usage

**Symptom:** You pay for the Claude API, your billing address is out of date, and you are unsure where to change it in the Claude Console.

**First check:** Determine which kind of API customer you are. The fix differs between self-serve accounts (usage tiers 1-4) and paid API contracts.

**Case 1: Self-serve, usage tiers 1-4.** On these accounts the billing address is tied to the payment method, so you change the address by updating the payment method. In the Claude Console, open Settings > Billing and click the pencil icon to the right of your current card number.

**Case 2: Paid API contract.** Contract customers can change the address directly. In the Claude Console, go to Settings > Billing > Billing Addresses and make the update there.

**Case 3: The payment method's address is not the one you need.** Suppose that your account is self-serve and the card on file carries an address that differs from your primary business location. Because the billing address follows the card, getting an address that differs from the card's address takes a separate request. Contact Anthropic's Support team and supply documentation that verifies your primary business location.

| Situation | Where to act |
|---|---|
| Self-serve API, usage tiers 1-4 | Claude Console, Settings > Billing, pencil icon beside the card number |
| Paid API contract | Claude Console, Settings > Billing > Billing Addresses |
| Address must differ from the payment method address | Anthropic's Support team, with documentation |